**"Or sign in with Claude.ai" doesn't appear after logging out**

A user moving a Claude Desktop device with a managed profile to the Enterprise Admin Console chooses **Log out** and expects to see **Or sign in with Claude.ai**. When the option isn't there, the fix is on the admin's side and involves deleting two keys. One of them has to go from both the managed profile and the response that the bootstrap server returns, and that key is `disableDeploymentModeChooser`. The other has to go from the profile, and that key is `deploymentMode`.